An invoice's due date is not necessarily the day the money arrives, so a forecast can shift each invoice by the customer's own payment history. With illustrative data, an invoice due Apr 22 from a customer with a 7-day mean lag is expected Apr 29, and one due May 5 with a 12-day mean lag is expected May 17. Adding mean lag to due date in this way is Step 3, adjusted inflow dates, in the worked example of cash-flow-snapshot, a skill in Anthropic's Small Business plugin.